Dashboards at an online furniture retailer went quiet two days after a secret rotation. The on-call engineer finds that the monitoring vendor revoked the old secret on schedule, and that the earlier apply had been refused.

That apply ran through the Anthropic Terraform provider with a personal key scoped to the organization. When an apply replaces the credentials of an OpenTelemetry destination (`anthropic_telemetry_destination`) and the Claude API refuses the key, the destination keeps its old credentials. Its exports stop once the observability platform revokes them, which explains the delay.

The remedy is a different credential. For changes to OpenTelemetry destinations, workspace members or external keys, the provider block should have a credential with `org:admin`, not an organization-scoped personal or service account key. A federation profile whose rule has `org:admin` qualifies, and so does a login with `--scope org:admin`. She switches credentials and applies the new secret again.